You set a limit of one minute, yet the timeout error showed up roughly three minutes later. This is expected in the Anthropic TypeScript SDK: the `timeout` value restarts for every attempt, and a timed-out attempt is retried twice by default, which makes three attempts in total. A Claude API request whose second or third attempt succeeds in time returns normally. When the final attempt also exceeds the limit, the call fails with a subclass of `APIConnectionError` named `APIConnectionTimeoutError`.